Three approaches to verifying an agent's work have proved effective in Anthropic's experience: defining rules, visual feedback, and LLM as a judge, in which another language model assesses the output. Each one gives Claude a concrete way to evaluate what it produced, which Anthropic regards as the key to this step. The list comes from Anthropic's September 2025 guidance on building with the Claude Agent SDK.